Ingrid configured her company's Claude Code policy in the admin console and assumed it now held everywhere. Then she learned that a contractor works from a personal laptop and that one team runs Claude Code through Amazon Bedrock.

Managed settings delivered from the admin console are a client-side control, and they have known limits. An engineer can get around them on a device the organization doesn't manage. They are bypassed when Claude Code is set to use a third-party provider such as Amazon Bedrock or Google Cloud's Agent Platform. Claude Code can also apply its local cache of console settings at startup, so an engineer's edit to that cache can apply until the next successful fetch.

For stronger enforcement, Ingrid should deliver the settings file through MDM to enrolled devices. By default, any policy key left in the console makes Claude Code ignore the MDM copy, except for keys read from every source.